One substandard result from a repeating agent run is best answered by encoding the correction into the system, so that every later iteration benefits and not just that single case. Three design habits sit alongside this: a clean codebase, since Claude copies existing patterns and conventions; skills that capture a team's standards so Claude can check itself; and accessible framework and library documentation, which carries current best practices. These points are part of the Claude Code team's advice on maintaining code quality in loops.